Museum curators plan exhibitions with an assistant on Claude Opus 5.5 that searches the collection catalog through tools. Over weeks of planning, the automatic recaps sometimes come back blank.

With threshold compaction (beta, `compact-2026-01-12` header on the Messages API), the API summarizes older context at a token trigger. When `tools` are defined, Claude Opus 5.5 can occasionally call one during summarization, leaving a `compaction` block with `content: null`. The prevention is to set `instructions` to a prompt that explicitly tells the model not to call tools, for example:

```text
Summarize the transcript inside <summary></summary> tags. Include relevant information in the summary for continuing the task in the next context window. Do not call any tools while writing this summary; respond with text only.
```

The final sentence of that prompt carries the ban on tool calls. One exception applies: a message thread doesn't accept `instructions`, so this fix is unavailable there.